While writing an onboarding wiki for a museum's audio-guide generator, a developer reaches the question of who at Anthropic looks at flagged prompts, under what conditions, and what trace it leaves. Her draft guesses that any Anthropic employee might.

On Claude Platform the group is narrower. Only a small, specialized team of approved reviewers at Anthropic reviews what automated safety monitoring finds in prompts and responses. That team has access only while the workspace's Anthropic Human Review setting is on, which is the default for new workspaces on Anthropic-managed storage.

The trace comes from Access Transparency, the feature that records views of an organization's data by people at Anthropic. Each time someone views the data, an `anthropic_access` event is recorded, where Access Transparency covers the access. The wiki should keep that qualifier, since Access Transparency does not cover every piece of data in the organization.